Through the Messages API, the browser use tool has the status Available on Amazon Bedrock (bedrock-runtime), Claude Platform on AWS, and Microsoft Foundry (hosted on Azure). The tool lets Claude read and act on webpages in a browser your application runs. The shared status does not mean a shared model list: bedrock-runtime supports 13 models, Claude Platform on AWS supports 11, and Microsoft Foundry (hosted on Azure) supports seven. Confirm both the platform and the model version before sending `browser_toolset_20260801`.